**Does `user_input` take `only` and `except` like the other web_fetch URL sources in `anthropic_beta_agent`?**

No. In the `anthropic_beta_agent` data source of the Anthropic Terraform provider, which retrieves a Managed Agents agent, the read-only block `tools.agent_toolset_20260401.configs.web_fetch.url_sources.user_input` has just two nested options: `all` and `none`.

Its two siblings under `url_sources` are richer. Both `client_tool_results` and `server_tool_results` have four options: `all`, `none`, `only` and `except`. There, `only.tools` lists the tools whose results contribute and `except.tools` lists the tools whose results do not, each with between 1 and 128 differently named entries. The `user_input` block has no such tool list. The provider is in public beta, so breaking changes may occur.